If users' devices can reach an MCP server over HTTPS, an administrator can deploy it in Claude Desktop on 3P, whether the server is public or internal. Connectors listed in the Claude connector directory at claude.com/connectors qualify too, except for one group. Those hosted on Anthropic infrastructure work only in standard Claude Desktop, apart from Microsoft 365. The directory identifies that group with the label "Made by Anthropic".